# Code review: a script that fetches a Claude Enterprise IP allowlist

The script below is the first step of a job that reads a Claude Enterprise organization's IP allowlist and later replaces it. The author planned to keep only the ranges from the response.

```bash
curl https://api.anthropic.com/v1/organizations/ip_allowlist \
    -H 'anthropic-version: 2026-10-21' \
    -H "Authorization: Bearer $ANTHROPIC_API_KEY"
```

**The wrong header was dropped.** `anthropic-version` is optional on this endpoint, but `anthropic-beta` is required because the IP Allowlist API is in beta. The corrected call is:

```bash
curl https://api.anthropic.com/v1/organizations/ip_allowlist \
    -H 'anthropic-version: 2026-10-21' \
    -H 'anthropic-beta: admin-ip-allowlist-2026-10-22' \
    -H "Authorization: Bearer $ANTHROPIC_API_KEY"
```

**Check what `$ANTHROPIC_API_KEY` holds.** For Claude Enterprise, this read accepts an organization-level Admin API key with the `read:ip_allowlist`, `write:ip_allowlist` or `read:org_audit` scope.

**Keep more than the ranges.** The response is a `BetaIPAllowlist` object containing `type` (`"ip_allowlist"`), `enforcement`, `ip_ranges` and `ip_ranges_version`. Save `ip_ranges_version` alongside `ip_ranges` and send it with the replace. Doing so stops the replace from overwriting an edit that someone else made between this read and the write. The value is opaque, so the job should store it and pass it back unchanged.

**Do not plan to set `enforcement` from the job.** The field reports `type: "enabled"` for an enforced list and `type: "disabled"` for one that is not enforced, and it is read-only. Enforcement is turned on or off in the organization's settings. The job can still log the value to show whether the ranges are in effect.